**From a chat suggestion to a new account**

Claude suggests a connector in a chat, the person decides to add it, and they have never used the application behind it. Signing in with Claude (in beta) covers this case: they can register with the developer's application as part of adding the connector. The same is true when they start from the Connectors Directory. Claude asks through a dialog box, where **Use a different login** is the alternative and the sign-up path is labeled **Continue with Claude**.